**Keyed tables or plain files: where fraud-skill reference data goes**

Having a join key decides where reference material lands in the anthropics/healthcare fraud-detection skill. Tables that detectors join on HCPCS, NPI, ICD-10, county or similar keys go into `reference.duckdb`. Policy manuals and MLN PDFs, the NCCI manual among them, have no such key, so no table is built for them; adjudicate prompts refer to them by name instead. `fetch-reference.js` downloads such a document with curl, runs `pdftotext -layout` to produce `policy/<name>.txt`, and leaves it on the filesystem as `policy/*.{pdf,txt}`.